Each self-hosted Claude Managed Agents server that keeps its data in PostgreSQL (`store.backend: postgres`) opens at most `24` connections in its database pool unless configured otherwise. The figure is per server, and the lowest allowed value is `4`. An operator changes it with the `store.pool_max_conns` key in the settings file or with the variable `CMA_STORE__POOL_MAX_CONNS`, which overrides the file.